Noura manages purchasing for a mid-sized furniture maker. She wants a chat bot in Zoom that takes a purchase request, passes it to a manager, and waits for a yes or no. Her developer asks whether the bot needs to remember anything between messages.

The team-chat skill in the Zoom plugin, a partner-built Claude plugin in the GitHub repository anthropics/knowledge-work-plugins, has an example titled "Database Integration (Stateful Bots)". A stateful bot keeps stored information from one message to the next. The example advises storing state when a bot needs any of these:

- multi-step workflows
- approvals
- linking Zoom users to internal system users

Noura's bot handles approvals and runs over several steps, so it matches two of the three cases. If it also ties each requester's Zoom identity to a user in the company's purchasing system, it matches the third. By that advice, her developer should store state.